"Streaming thinking summaries" and "Build an agent that thinks across tool calls" are two Anthropic examples for thinking, the Claude Platform feature in which Claude reasons through a problem before answering. They solve separate problems. The first concerns presentation: a summary of the thinking is shown as it arrives, ahead of the answer. The second concerns agent design: a small inventory agent uses tools, reasons between the calls, and keeps its reasoning from turn to turn.